**Reading saved notes before doing the work**

Asked to review an async API client in a brand-new conversation, Claude Sonnet 4.6 did not begin with the code. It first found out what notes existed, then opened the one file it saw, which carried the heading "Code Review: Multi-threaded Web Scraper" from an earlier session. The review came afterward. This sequence appeared in session 2 of a Claude Cookbook tutorial dated May 22, 2025, and it consisted of two calls to the memory tool (`memory_20250818`): the directory listing `view /memories`, then the file read `view /memories/review.md`.